**New to this. My GitLab job with Claude Code fails with an authentication error, and I'm using a key straight from Anthropic, no cloud provider. What should I look at?**

You're on the Claude API, so the value to examine is `ANTHROPIC_API_KEY`. Confirm two things about it: that the key is valid and that it hasn't expired. In Claude Code for GitLab CI/CD, a beta integration that GitLab maintains, this key is required whenever the Claude API is the provider. It belongs in a masked CI/CD variable under **Settings** → **CI/CD** → **Variables**, protected if needed. If you have to replace it, update that variable and keep the key out of your repository.